A junior analyst at a consulting boutique has been told to plot a client's rivals on a single four-box chart, and she cannot decide what the two sides of the chart should measure. That chart is a 2x2 matrix, and each side is an axis. One place to find starting points is Anthropic's GitHub repository anthropics/financial-services. Inside its Market Researcher agent plugin, the competitive-analysis skill carries a file called "Frameworks Reference", stored at `references/frameworks.md`, which lists common axis pairs for a 2x2 matrix.

The file is sorted by industry and covers five of them: Technology/SaaS, Consumer/Retail, Financial Services, Healthcare and Industrial. Every industry gets two pairs, which makes ten in total. To use it, she opens `plugins/agent-plugins/market-researcher/skills/competitive-analysis/references/frameworks.md`, finds the line for her client's industry, and picks one of the two pairs written there.